**Does Claude Code ask before every dynamic workflow launch, or just once?**

Your permission mode decides whether you're asked to approve a dynamic workflow, the script that coordinates many subagents for a task:

- **Manual and accept edits:** you're prompted on every run, unless you picked **Yes, and don't ask again** for that workflow in the current project.
- **Auto:** the prompt appears on the first launch only. Any **Yes** records consent in your user settings, and later launches start without asking. If ultracode is on (the setting that has Claude plan workflows automatically), the prompt is skipped entirely.
- **Bypass permissions:** there is no prompt, and the run starts immediately.

Runs under `claude -p` or the Agent SDK don't show this prompt either.